One extra level of nesting is needed to let a Claude Managed Agents agent pass work to subagents, start workflow runs, or consult an advisor model through the Anthropic Terraform provider. The agent's `multiagent` object has a single key, a type name with a date in it, and the settings `subagents`, `workflows`, and `advisor` belong one level below. That key is `multiagent_20261001`:

```hcl
multiagent = {
  multiagent_20261001 = {
    workflows = { disabled = {} }
  }
}
```

Here, `disabled = {}` turns workflows off.